**`QueryEngineTool.from_defaults`**

`QueryEngineTool.from_defaults`, from `llama_index.core.tools.query_engine`, wraps a LlamaIndex query engine as a tool. It takes `query_engine` and a `description` of what the tool is useful for. The Claude Cookbook RouterQueryEngine notebook (March 1, 2024), in Python with Claude Opus 5.5 as the LLM, wraps its summary and vector query engines this way. The router's logged reasoning cites the description when choosing a tool. The spelling "eassy" is the notebook's own.

```python
from llama_index.core.tools.query_engine import QueryEngineTool

summary_tool = QueryEngineTool.from_defaults(
    query_engine=summary_query_engine,
    description="Useful for summarization questions related to Paul Graham eassy on What I Worked On.",
)
vector_tool = QueryEngineTool.from_defaults(
    query_engine=vector_query_engine,
    description="Useful for retrieving specific context from Paul Graham essay on What I Worked On.",
)
```